**Why chat and session counts can rise after November 20, 2026**

Every day on which a chat receives a message adds that chat to the conversation count, including days when the message is counted on the session side. For this reason `chat.distinct_conversation_count` can go up for chats in Chat and Cowork unified under the new session rule. The number of sessions, `sessions.distinct_session_count`, can also go up, although some users can see it drop. Both fields sit in `chat_cowork_unified_metrics`, returned by List User Activity in the Claude Enterprise Analytics API.